# Design note: why SEP-1303 needed no break in the Model Context Protocol

Tools in the Model Context Protocol (MCP) report failures in two ways. A Protocol Error is a standard JSON-RPC error, suited to problems such as an unknown tool or a server error. A Tool Execution Error travels inside the tool result, with `"isError": true` set. Proposal SEP-1303 (created 2025-08-05, status Final) assigns all tool input validation failures to the second mechanism.

The motive is visibility. A result flagged with `isError` reaches the model, which can then interpret the validation message and correct its own arguments. A Protocol Error is caught by the MCP client at the application level.

SEP-1303 describes the change as backwards compatible and gives four grounds:

- The structure of the protocol is left as it was.
- The change only clarifies behavior that was ambiguous. The 2025-06-18 tools specification listed "invalid arguments" under Protocol Errors and "invalid input data" under Tool Execution Errors.
- Every existing error type and format is retained.
- Behavior improves while existing implementations go on working.

For a server author, this means that both mechanisms already existed, and adoption consists of choosing the tool-result form when an argument fails validation. According to the proposal, servers that follow the clarified behavior continue to work with all existing clients, and the models that call them get better self-recovery.

These statements describe the design at the time of acceptance. SEP-1303 is preserved as a historical record and does not track later protocol changes, so authoritative requirements come from the current MCP specification and its changelog.